**Aren't plugin skills like /draft-content fixed? I keep giving Claude the same feedback on every campaign.**

They aren't fixed. A plugin skill such as /draft-content, from Claude's Marketing plugin, is a starting point. You can customize it with your own practices and expertise, or save the work you've done as a skill of your own. In Claude Cowork, after refining the drafts in a task, send a prompt like this:

```
Make what we've done in this task so far into a skill, or edit the /draft-content skill with my feedback.
```

It takes a few minutes of conversation, and the skill runs with your standards from then on.